Getting Claude Code ready for Salesforce work takes four steps. First, install the Salesforce CLI along with Node.js LTS and Python 3.8 or later. Second, authorize the org:

```
sf org login web
```

Third, install the plugin, and fourth, open a Salesforce DX project. These are the setup instructions published in the Claude marketplace for the plugin named Salesforce Development.